At a property management firm, the maintenance-ticket MCP server lives on one hostname and the company login service on another, run by a separate team with its own traffic filtering. Aisha already let Anthropic's traffic through to the ticket server, yet the Claude connector still won't connect.

Claude's OAuth discovery has two rounds when the hosts differ. First it reads protected resource metadata from the MCP server. It then sends a second round of discovery requests to the authorization server host listed in `authorization_servers`. If that second host sits behind a different CDN or WAF (web application firewall), it must also be reachable from Anthropic's egress range, the outbound IP addresses that claude.ai connectors use.

Aisha should ask the login team to allowlist Anthropic's published outbound IP range in their WAF or CDN, or to exempt the OAuth paths from the blocking rule.